Lesson invoices at a music school are drafted by an assistant whose runs are tied to one exact revision of its setup. After each edit, the developer lists the whole history only to find the number of the revision just made.

That extra lookup is unnecessary. For a Claude Managed Agents agent, the Anthropic Go SDK's update call returns an object that carries the new version number:

```go
params := anthropic.BetaAgentUpdateParams{
    Version: anthropic.Int(agent.Version),
    System:  anthropic.String("You draft lesson invoices."),
}
updatedAgent, err := client.Beta.Agents.Update(ctx, agent.ID, params)
if err != nil {
    panic(err)
}
fmt.Printf("New version: %d\n", updatedAgent.Version)
```

The error check comes first, and `updatedAgent.Version` is read only after it passes. A session can then name that specific version through the `OfBetaManagedAgentsAgent` variant of its `Agent` field, which Go SDK 2.16.0 and earlier call `OfBetaManagedAgentsAgents`.